**When your environment is missing from Claude Tag's picker**

If an environment you built never shows up in Claude Tag's picker, check where you made it. Anything created at claude.ai/code belongs to your individual account and won't be listed. To let Claude Tag go beyond Trusted access, the network level it starts at, open Organization settings, go to the Cloud environments page and pick a more permissive level, such as Full access for any domain. Then pin the result on the scope, for example a Slack channel or workspace. What you have made is an organization-shared environment. Claude Tag runs on Team and Enterprise plans.